Sessions in Claude Managed Agents (beta) move through a lifecycle of two steps. Step one creates the session, which is an agent instance within an environment. Step two sends a user event to that session, and this event is what starts the work. A shortcut exists for developers who already know the first instruction: supplying `initial_events` on the create request merges both steps into a single call. Java and PHP spell the field `initialEvents`, while C# and Go use `InitialEvents`.